A postdoc in materials research keeps patching around things that the Model Context Protocol (MCP) does not express well for his experiments. He has a growing list of workarounds and would like them to influence the protocol instead of living in his private notes.

He can bring that list to the MCP Scientific Computing Interest Group. The group gathers use cases from practitioners in both research and industry. It does so to understand where gaps exist that would warrant developing an extension or improving the protocol itself. What it learns may lead to the formation of working groups, though that is a possible outcome and not a promise. His route is to describe his use cases in the #scientific-computing-ig channel on the MCP Contributors Discord, which anyone may join.